An unencrypted zip file, saved wherever the member chooses, is what leaves Claude Desktop when a Claude for Government member exports data for a new computer. That file never passes through the Claude for Government service on its way between machines. Tenant administrators and organization owners should understand these points before they enable the off-by-default setting that permits the export, **Export and import between computers**.